Claude Approvals (beta) has an observe-only mode, according to Anthropic's article "The path to an AI-native SDLC". It serves the same purpose as shadow mode, in which an agent assesses live changes without taking action. The article says that new AI reviewers at Anthropic start in shadow mode, and that people approve their comments until they trust the reviewer.